A game studio uses Claude for character dialogue, bug triage and marketing copy. The bill has grown, and the producer asks three things: who is spending, who is spending most, and when.

The Usage and Cost Analytics API on Claude Platform, in beta, handles all three. To attribute spend, it breaks cost and token usage down by workspace, API key, model, service tier, or the identity that made each request; the chosen dimensions go in `group_by[]`. To find top consumers, it ranks results by tokens, requests, or cost through `order_by`, largest first by default, which answers a question like "which API keys spend the most this month?" To build a time series for dashboards and finance reports, it splits results into daily, hourly, or per-minute buckets: set `time_bucket_width` to `1d`, `1h`, or `1m`, and set `order_by=time`.